**Finding out every time a session switches models**

Grace records which model answered each support ticket in a tool built on the Claude Agent SDK for TypeScript. She noticed sessions that changed models during busy periods with no notice in her logs. Notices arrived only when a model was not found or access to it was denied.

The notice is the `system/model_fallback` message, and version 0.3.174 widened its coverage. From that release, SDK consumers received it for all fallback triggers: `overloaded`, `server_error` and `last_resort`, in addition to `model_not_found` and `permission_denied`. The message's `trigger` field gained the values `server_error` and `last_resort`.

After upgrading to 0.3.174 or later, Grace logs every `system/model_fallback` message together with its `trigger`. She also updates her switch statement, written for the earlier triggers, so that it covers all five.